Noor is writing the callback handler for a Model Context Protocol (MCP) client. When the responding server's identity differs from the one she expected, her draft logs a warning and carries on with the login.

That behavior violates MCP proposal SEP-2468 (created 2026-03-25, Final). The issuer (`iss`) parameter identifies the authorization server that sent a response, and MCP clients MUST validate it in three steps:

1. Determine the expected issuer for the authorization request.
2. Compare the received `iss` value against that expected issuer.
3. Reject the authorization response if the two do not match exactly.

When validation fails, the client MUST treat the response as invalid and abort the authorization flow. Noor should replace the warning with a hard stop, and establish the expected issuer before redirecting the user. Authoritative wording lives in the current MCP specification.